**`claude plugin validate` and the `bin/` folder**

`claude plugin validate` gained a new warning in Claude Code 2.1.336 (December 3, 2026). The warning appears for a plugin that has files in its `bin/` folder, because claude.ai refuses such a plugin.

```
claude plugin validate
```

The release also changed the `--strict` flag of this command: with `--strict`, a plugin with files in `bin/` fails validation, whereas the plain command only warns about it.